`## Business context` is the heading under which the smb-onboard skill of Anthropic's Small Business plugin must write what it has learned about a business. The skill's pass criteria place that heading in the Cowork session memory directory. In the example transcript, after the made-up owner approves her profile, Claude confirms the save with the words "Saved. Every skill from here will know your business."